**Q: I'm on Max and have several older Claude projects. My understanding from the September 2026 announcement was that they'd carry on unchanged and get upgraded later. Did I read that correctly?**

Yes. Anthropic said on September 17, 2026 that existing projects on Pro and Max plans would keep working as they had been, and that it would upgrade them as the rollout of redesigned projects expands to chat and Cowork. It also described the order of the rollout. Over the coming week, access to redesigned projects would expand to more Claude Code users on Pro and Max plans. Updated projects across all of Claude, and on Team and Enterprise plans, would come after that.